**Computer use with Claude Opus 4.5 and Claude Opus 4.6**

Computer use, where Claude works from screenshots and UI elements, gains from the vision upgrade in Claude Opus 4.5 and Claude Opus 4.6. Their better performance on image tasks is not confined to standalone pictures; it carries over to this setting. Relative to previous Claude models, both interpret screenshots more reliably and make sense of UI elements more dependably.